# Editing exercise: five sentences about Sealed Safety Data that need repair

Each draft sentence below describes Enterprise Frontier Safeguards (EFS), which is in beta, and each loses a detail. Sealed Safety Data is the prompts, responses, and model reasoning, encrypted in Anthropic's format, that EFS keeps in a bucket in your own cloud account.

**Draft 1:** "The retention period starts when the response finishes."
The starting point is wrong. The period, which runs up to 28 days, is counted from when you send the request.

**Draft 2:** "Claude Platform on AWS has its own retention limit."
No separate figure applies. Claude Platform on AWS retains Sealed Safety Data for up to 28 days after the request is sent, just as Claude Platform and Claude Models on Google Cloud (Anthropic managed) do.

**Draft 3:** "In Google Cloud Storage, an object vanishes for good the moment it's deleted."
This merges two events. The bucket's lifecycle rules delete an object after it's 28 days old, and permanent removal follows no sooner than a day afterward.

**Draft 4:** "In Amazon S3 on Claude Platform, Anthropic deletes an object when its oldest content expires."
The test covers the entire object. Anthropic deletes it once everything that it contains is past the retention period.

**Draft 5:** "An Amazon S3 bucket on Claude Platform is clear of a request's Sealed Safety Data as soon as the retention period ends."
The exception is missing. Anthropic does delete objects whose contents are all past the period, but old versions and some objects stay in the bucket longer.